**Asking around in chat for whoever flipped the switch**

A trivia-game developer notices that `terraform plan` wants to restore the build job's access to a Claude Platform workspace. Nothing in the repository history explains it, and nobody in the team chat remembers touching anything.

The access comes from a federation rule managed with the Anthropic Terraform provider, and someone disabled it in that workspace outside Terraform. The Compliance API answers the question: it records each such change and who made it. It covers both directions:

- Someone disables the rule in a workspace that an `anthropic_federation_rule_workspace` resource names. The next plan shows the change, and the next apply enables the rule there again.
- Someone enables the rule in another workspace. A plain `terraform plan` reports no changes, and the rule stays enabled.

In either case, look in the Compliance API for the person who made the change.